Failure handling in a Claude Managed Agents workflow run (beta) has two stages. First, the server usually runs the failed agent once more, on a new thread, while the run's other agents keep working. If that agent fails again, the workflow program, which the session's agent wrote, can handle the failure or let it end the run. A handled failure can still leave the run ending `completed`, so tell the agent that the session runs to report what failed.